Someone with one product launch animation who needs square, vertical and widescreen versions can ask Claude to adapt it. A marketer can also request "5 variations of this campaign with different headlines and calls to action," have animated social posts made from a launch brief, get a feature announcement built from brand guidelines, or have an existing Launch Campaign file made more dynamic. These five uses are the ones suggested in the Claude marketplace listing for the Jitter connector, which links Claude to the Jitter motion design platform.